Letting Claude check more of its own output end-to-end, instead of leaving all review to a person, is how the Claude Code team suggests strengthening verification in a loop. Claude needs tools or connectors through which it can see the result, measure it or interact with it, and the team notes that self-verification gets easier as checks become more quantitative. The vehicle the team recommends is a skill: the user's manual checking steps written down as a SKILL.md.